A developer who wants code on Cloud Run, Cloud Functions, App Engine, Compute Engine, or GKE with Workload Identity to call the Claude API under its Google identity needs two things in that environment: reachability of the instance metadata server and a service account attached to the workload. Given both, the workload can ask for a token signed by Google that represents the service account. That Google-signed identity token is the credential presented in Workload Identity Federation (WIF) with Anthropic.